Lena uses Claude Code with a Claude API key on a gitlab.com project. Her session has a limited watch, the reduced follow-up that a session gets when `/ship` doesn't commit and push for it. She has been pasting pipeline results and fresh review comments into the prompt herself.

On gitlab.com, bitbucket.org, and dev.azure.com, a limited watch can read checks and new comments too. Lena creates a token on her host and saves it in git. The watch also needs three other things: a terminal session, an HTTPS remote, and a pull request (a merge request, on GitLab) that is already open when the watch starts. She opens hers, then types `/ship`.

This reading is unavailable if the HIPAA configuration is applied or `CLAUDE_CODE_DISABLE_NONESSENTIAL_TRAFFIC` is set, so she checks both first.